# How to use Claude API features ahead of the Rust SDK's types

Requests and responses in the Anthropic Rust SDK (beta) are typed, yet you can still reach API features outside the ordinary types. Work through these four cases to find yours.

**1. The feature is an API beta.** Import the types from `anthropic::types::beta`, name the beta on the params builder with `add_beta()`, and send the call through `client.beta()`:

```rust
let question = BetaMessageParam::user("Hello, Claude");
let params = MessageCreateParams::builder()
    .model(Model::ClaudeOpus5_6)
    .max_tokens(1024)
    .messages([question])
    .add_beta(AnthropicBeta::ContextManagement2025_06_27)
    .build();
let message = client.beta().messages().create(params).await?;
```

**2. A request parameter has no type.** Attach it to the finished params by name with `extra_field()`. The name here is a placeholder:

```rust
let params = params.extra_field("new_parameter", true);
let message = client.messages().create(params).await?;
```

**3. A response field has no type.** Run `cargo add serde_json`, convert the message to JSON, and index into it. The lookup gives null when the response lacks that field:

```rust
let fields = serde_json::to_value(&message)?;
println!("{}", fields["new_field"]);
```

**4. A whole endpoint has no method.** The client exposes `get()`, `post()` and the other HTTP methods, so you can address the path yourself. Build the body with `json!`, pass it to `json_body()`, and read the result as a `Value`. The widget path below is illustrative:

```rust
let body = json!({ "name": "my-widget" });
let widget: Value = client.post("/v1/widgets").json_body(&body).await?;
```

Case 1 keeps you on typed values throughout. Cases 2 to 4 cover what is missing at the level of a parameter, a field and an endpoint respectively.